Marcus manages a fleet of Windows laptops. He added three internal servers to the agency's approved host list for Claude, then watched a command in a developer's coding session reach a server that wasn't on it.

Nothing is broken. Code sessions in Claude Desktop on Claude for Government have no operating-system-level sandbox on Windows. The shell commands Claude runs go straight to the device, controlled by the permission mode the user chooses for the session and by the agency's own endpoint and network controls. Neither **Allowed network hosts** nor **Allowed workspace folders** on the Config page limits what those commands can reach, read, or change on Windows. Marcus should enforce network and file boundaries with his existing endpoint and network tools. He can also turn on **Require approval for each command** on the **Shell commands** card so Claude prompts before using its shell tool.